**Preflight checklist before enabling risk detection**

Work through these items before you offer risk detection, the feature of self-hosted Claude Managed Agents that reviews agent sessions and flags risky ones.

**1. Confirm the inference provider.** Four are supported: the Claude API, Amazon Bedrock, Claude Models on Google Cloud (Google managed), and Microsoft Foundry.
- On Google Cloud, the organization policy `constraints/vertexai.allowedPartnerModelFeatures` must allow `publishers/anthropic/models/claude-haiku-5-5:structured_outputs`.
- On Microsoft Foundry, map the model ID when your deployment has a different name from it.
- With `inference.provider` set to `gateway`, the **Risk detection** page is visible, but each check fails immediately.

**2. Rule out unsupported server setups.** The feature is unavailable if you use your own authorization service, if the server is set up for several tenants, or if it is set to reject calls that have no workspace.

**3. Decide whether to touch `risk_detection.serve`.** Left unset, it is on whenever the server can run the feature, and `false` turns it off. Writing `serve: true` yourself means the server won't start if `retention_age` is under `672h`, if a `mail` section has only one of `mail.username` and the password, or if the server is set up for several tenants.

**4. Put settings in the right place.** The keys `risk_detection.serve`, `risk_detection.retention_age` and `console.timezone` go in the server's settings file, one nesting level per dot. Their environment variables are `CMA_RISK_DETECTION__SERVE`, `CMA_RISK_DETECTION__RETENTION_AGE` and `CMA_CONSOLE__TIMEZONE`, but Docker Compose and Kubernetes deployments must use the file instead. On Kubernetes, the keys sit under `config` in the existing `server` block.

**5. Apply the change** after every edit.